**Worked example: checking a draft entry for claude-code-playground**

Suppose a member of Anthropic's DevRel team asks Claude to prepare a hooks example for anthropics/claude-code-playground, the team's GitHub collection of Claude Code setups, skills and demos. The draft is a write-up composed from scratch and saved loose, outside any folder of its own. Claude checks it against the repository's `CLAUDE.md`, the file that sets the rules for working there, and finds four things to address.

*Structure.* A new entry has to start from `_template/README.md` and meet every item in `_template/PREFLIGHT.md`. Claude rebuilds the write-up from the template and moves it into its own folder under the matching directory. The directory map in `README.md` lists `claude-code/hooks/`, which fits a hooks example.

*Internal references.* The draft calls a model by an internal codename and links to a Slack thread. Both have to go. The repository permits references only to publicly available models under their public names, so the model can be named only if it is public. The same rule bans go-links, internal hostnames, internal document links, customer data and internal metrics, and Claude looks for those as well.

*Wording.* A long closing paragraph says the author will keep the example updated and help anyone who gets stuck. Claude deletes it, because entries are shared as-is and may not promise support or maintenance. It also trims the remaining text, since `CLAUDE.md` asks for plain, concise prose.

*The scan.* Before committing, Claude runs the private repository's pre-flight scan. Whatever the scan reports is fixed before the commit is made.